How should a developer at a furniture maker know whether her per-project Claude costs are complete? Her current check compares the summed rows to a figure typed in from elsewhere, and it fires an alert over a gap of a tiny fraction.

With the Usage and Cost Analytics API's beta reports by project or project tag (header `analytics-usage-cost-2026-08-24`), the right reference total comes from sending the same request with its group-by values left out. Everything else in the request stays the same.

She then compares the sum of the grouped rows with that total. A difference confined to the last few decimal places is rounding and needs no action, so her check should tolerate it. A larger gap has another cause, such as skipped rows that have no project or no tag value, and deserves investigation.